**Both ends of a drag are pixel positions**

Pulling a slider handle across a page needs a start point and an end point, and Claude's browser use tool (`browser_toolset_20260801`) expresses each as whole-number viewport pixels in the `left_click_drag` input:

```json
{
  "from": {"type": "coordinate", "x": 120, "y": 300},
  "target": {"type": "coordinate", "x": 410, "y": 300}
}
```

Each of these objects is a `CoordinateTarget`. An element reference can't replace either one, and the same restriction covers `scroll`, `mouse_move`, `left_mouse_down` and `left_mouse_up`. The five click members and `hover` are more flexible, taking a coordinate or a reference.